`client.beta.sessions.events.send` is the Python SDK beta method that adds system context to a running Claude Managed Agents session when given a `system.message` event. The event has a `type` and a `content` list of text items:

```python
client.beta.sessions.events.send(
    session.id,
    events=[
        {
            "type": "system.message",
            "content": [
                {"type": "text", "text": "The user's current timezone is America/New_York."},
            ],
        },
    ],
)
```

After this call, the timezone statement applies to the accompanying turn and all later turns. The agent's primary model must support `system.message`.